**How to prepare a repository's MCP servers, plugins and skills for Claude Code**

These steps assume a repository with a `.mcp.json` file, which lists the project's MCP servers, and a project settings file at `.claude/settings.json`. A key described below as allowed in any file can go in user settings (`~/.claude/settings.json`), project settings, local settings (`.claude/settings.local.json`) or the managed settings your organization deploys.

1. **Decide how the `.mcp.json` servers get approved.** To approve every server without a prompt, use `enableAllProjectMcpServers`. To approve only particular servers, use `enabledMcpjsonServers`. To reject particular servers, use `disabledMcpjsonServers`. All three keys are allowed in any file.

2. **Register plugin marketplaces.** `extraKnownMarketplaces` registers marketplaces for a repository or for an organization. Any file accepts it, so the project file suits a marketplace meant for one repository.

3. **Switch plugins on or off.** `enabledPlugins` handles individual plugins per scope and is also accepted in any file.

4. **Decide whether skills may run inline shell.** If skills and custom commands should not do so, add `disableSkillShellExecution`. It too can be placed in any of the four files.

5. **Leave skills from MCP servers to the administrator.** The key that turns skills from MCP servers other than connectors on or off is `disableDirectMcpSkills`. It applies to an organization and can go only in managed settings, so it cannot be part of the repository's `.claude/settings.json`. Send that request to whoever deploys your organization's managed settings.